**Screenshots and mouse clicks for reading product pages: right tool?**

*So my side project has Claude visit a few shop sites, follow links and pull out specs. I started with the computer use tool since it's the one I'd heard of.*

Take a look at the browser use tool, which is the closer fit when a task never leaves the browser. With it, Claude navigates, reads and interacts with webpages in a browser environment that you run yourself.

The computer use tool (`computer_toolset_20260801`) is aimed at a whole desktop: it gives Claude screenshots plus mouse and keyboard control through member tools such as `screenshot`, `left_click` and `type`. Keep it for work that reaches outside webpages, and use the browser use tool for your shop-site project.